Managed Agents, one of the three ways to run Claude Commerce Agents (Anthropic's anthropics/commerce-agents repository) alongside the Messages API and the Claude Agent SDK, keeps one credential per MCP server in a vault held by the platform. The business's MCP server works out which customer is calling from the authenticated request. Two options exist for carrying a per-customer identity: one vault credential for each customer session, or a signed claim that the business's gateway verifies on every request.